`quickdesign video subtitle` is the QuickDesign CLI's command for burning captions into a video. In its basic form it takes an input file, an output path given with `-o`, and `--wait`:

```bash
quickdesign video subtitle ./final.mp4 -o ./final-subbed.mp4 --wait
```

Adding `--style <preset>` picks a baseline look for the captions. Any explicit flag then overrides a single field of that preset, so `--style tiktok --font Poppins --highlight-color cyan --words-per-line 2` starts from `tiktok` and changes only the font, the highlight color and the number of words per line.